`disallowedTools` is the frontmatter field that denies tools to a Claude Code subagent. It takes the same format as the `tools` field, a comma-separated string or a YAML list, and its entries are removed from whatever list applies, whether inherited or specified. Specifiers don't narrow the denial: an entry such as `Bash(git push *)` takes away the entire Bash tool, not only the push commands it appears to match.

```yaml
---
name: code-reviewer
description: Reviews code for quality and best practices
disallowedTools: Write, Edit
---
```